**Lab exercise: create a dream and predict the response**

*Goal.* Start one dream, the Claude Managed Agents job that rebuilds a memory store from past sessions, and confirm that creation returns before the work is done.

*Prerequisites.* Dreams are in research preview on the Claude API, so request access first at https://claude.com/form/claude-managed-agents. The beta header values for the feature are `managed-agents-2026-04-01` and `dreaming-2026-04-21`. You also need a Python SDK `client`, a memory store ID in `store_id`, and two session IDs in `session_a` and `session_b`.

*Step 1.* Write down what you expect for `status`, `outputs`, `session_id`, `model` and `usage`.

*Step 2.* Run the call:

```python
dream = client.beta.dreams.create(
    inputs=[
        {"type": "memory_store", "memory_store_id": store_id},
        {"type": "sessions", "session_ids": [session_a, session_b]},
    ],
    model="claude-opus-5-6",
    instructions="Focus on coding-style preferences; ignore one-off debugging notes.",
)
print(dream.id)
print(dream.status)
print(dream.usage.input_tokens)
```

*Step 3.* Compare your predictions with the following.

- The first line prints an ID shaped like `drm_01...`.
- The second prints `pending`. Dreams are asynchronous, so the full `dream` resource arrives in its starting state.
- The third prints 0. The same holds for `output_tokens`, `cache_read_input_tokens` and `cache_creation_input_tokens`, the other three counters in `usage`.
- `outputs` is `[]`, and `created_at` carries a timestamp.
- `session_id`, `ended_at`, `archived_at` and `error` are all null.
- The request sent `model` as a string, and the resource shows it as the object `{"id": "claude-opus-5-6"}`.

A common wrong prediction is an output store ID in `outputs`. That ID appears only after the dream starts `running` and the input store has been cloned.